**The Docker demo was fun, but I need something more reliable and cheaper to run. Where does Anthropic show that?**

Look at the Computer Use Best Practices quickstart. The README of the Anthropic Computer Use Demo (anthropics/claude-quickstarts) sends readers there for production-readiness patterns, since the demo itself is deliberately minimal. The Best Practices quickstart runs natively on macOS, with no container, and pairs with Anthropic's computer-use best-practices guide at https://claude.com/blog/best-practices-for-computer-and-browser-use-with-claude.

It shows common patterns for making computer-use agents more reliable and cost-effective:

- explicit tool definitions
- image sizing and pruning
- prompt caching
- server-side compaction
- batched tool calls
- a sandboxed shell
- trajectory recording